An integration architect at a utility looks after several old systems that have never shared data easily. He wants an AI assistant to draw on all of them, and he dreads the connection work.

Anthropic's customer story on IFS Nexus Black points to the Model Context Protocol (MCP) for this kind of problem. MCP was built and open-sourced by Anthropic, and the story says it facilitates easier connections between systems, including legacy infrastructure that has traditionally been challenging to integrate. The result, according to the story, is that Claude can bridge data silos, the separated stores of information that have long complicated industrial operations. The claim appears in the story's account of how IFS Nexus Black builds on Claude for industries such as manufacturing, energy, aerospace and defense, where its main product is an AI assistant for engineers called Resolve.